# Self-check questions: sports lookups and interactive inputs in the Claude apps

**1. A user follows the NHL, MLS and college football. Can Claude look up data for all three?**
Yes. The supported US professional leagues are the NFL, NBA, NHL, MLB, WNBA and MLS. College coverage consists of NCAA football, NCAA men's basketball and NCAA women's basketball.

**2. Which international soccer competitions can Claude look up?**
There are six: the Champions League, the English Premier League, La Liga, Serie A, the Bundesliga and Ligue 1.

**3. A user asks for detailed stats from a golf tournament. What happens?**
Golf is one of the supported individual sports, together with tennis, NASCAR, cricket and MMA. Detailed game stats, the category that includes box scores and player stats, are not available for golf or for NASCAR.

**4. Does a Serie A standings table appear as a visual widget on desktop?**
No. Claude displays sports data as text on all platforms.

**5. Claude shows a set of clickable options at the bottom of the chat, and none matches what the user wants to say. What can the user do?**
The user can type a response in the chat as usual. These options are called interactive inputs, and Claude may present them when it needs more information before responding. Clicking or tapping them is never required.

**6. What forms can interactive inputs take?**
They include multiple choice questions, multi-select options and a ranking interface.